**`message` and `title` in `Notification` hook input (Claude Agent SDK)**

`message` is the field of a Claude Agent SDK notification that holds a human-readable description, and every notification delivered to a `Notification` hook includes it. A `title` field may accompany it, but that one is optional. In TypeScript, cast the callback's input to `NotificationHookInput` to access the message field.

```typescript
import { HookCallback, NotificationHookInput } from "@anthropic-ai/claude-agent-sdk";

const notificationHandler: HookCallback = async (input, toolUseID, { signal }) => {
  const notification = input as NotificationHookInput;
  console.log(`Agent status: ${notification.message}`);
  return {};
};
```